**Who asked for a spend limit increase, and who decided it?**

To find out who submitted a spend limit increase request in the Claude API, read the `actor` field. The party who approved or denied the request is stored separately, in `resolved_by`, and code should allow for that value being `null`. A report listing requesters next to deciders would draw on these two fields of the `SpendLimitIncreaseRequest` object, which Deny Spend Limit Increase Request returns.